Picture a developer at a platform that offers Enterprise Frontier Safeguards (EFS) on Claude Platform who sends one of the platform's own requests through a workspace with EFS on. Anthropic can refuse it, and the fix is to stop routing the platform's own requests through that workspace. A request that lacks an approved user profile ID can be refused as well, in which case the fix is to confirm that it carries one. Either refusal arrives as a 400 approval error such as `storage_not_approved`.